The `pdf` Skill, Anthropic's Skill for PDF documents, receives the full text of the report in the Claude Cookbook notebook "Claude Skills for financial applications" (October 15, 2025). The prompt lays out the wording under headings such as EXECUTIVE SUMMARY, KEY METRICS and NEXT STEPS, and its last line is a formatting instruction. An excerpt:

```text
KEY METRICS
- Revenue: $3.2M (15% QoQ growth)
- Customer Base: 850 active customers
...
Format as a professional technical document.
```